A person who wants help right after an offer of support has gone away in Claude doesn't need to wait for it to return. They can visit claude.findahelpline.com to look up a helpline, or go to the website of Koko, the nonprofit behind the safety plan tool, to build a plan. This matters because Claude's crisis support banner stays away for roughly two hours once it has been shown.